Board-game night stalls when nobody remembers a rule, so a developer built a Claude feature that explains any rule from the rulebook text. It is brand new, with no earlier version to compare, and the publisher wants a quality number for each test question. Many wordings are correct, but good ones are accurate and complete.

A model-graded pointwise rubric suits this. A second Claude call acts as judge: it reads the input, a single output and a rubric (a list of quality criteria), then returns a score with a short explanation. The method is meant for open-ended outputs such as summaries, explanations and drafted emails, which have clear criteria but no single correct answer. Both reasons to choose it are present here: there is no baseline, and the publisher wants an absolute per-case number instead of a win rate.